`appDidBecomeActive`, `appDidEnterBackgroud`, `appWillResignActive` and `appWillTerminate` are the app lifecycle calls that an iOS app must forward to the Zoom Contact Center SDK, according to the `contact-center/ios` skill in the partner-built Zoom plugin for Claude. The skill lists this forwarding as a hard guardrail. The second name is spelled `appDidEnterBackgroud` in the skill, with no "n" before the final "d".